**Disable and Regenerate: managing a Claude invite link**

Admins and above on Claude Team and Enterprise plans have two actions for cutting off an invite link, the shared link for joining an organization.

- **Disable the link** immediately invalidates all existing links. No one can join via link until it is re-enabled.
- **Regenerate the link** creates a new link and immediately invalidates the previous one.

After either action the old link no longer works, so a person holding it should ask their admin for a new one.